`user.tool_confirmation` is the event that answers a paused tool call in Claude Managed Agents, meaning one whose `evaluated_permission` is `ask`. A scheduled session has nobody streaming it, so such a call would wait indefinitely. The app therefore runs a `session.status_idled` webhook handler, with its URL registered in Console, that lists the session's events and answers each paused call, denying it unless the user has supplied a rule. With async tools the webhook might not arrive, so the app also lists the events of `running` sessions on a timer and answers every call only once.